# Postmortem exercise: the key set that never refreshed

This fictional incident concerns an OAuth authorization server that accepts workload authorization grants, the JWTs that Anthropic signs for agents in Claude Managed Agents. The feature is in beta and available by request.

**Symptom.** Grants from a customer who had connected successfully began failing signature verification. Their headers still had the expected form, `{"alg": "ES256", "typ": "oauth-wag+jwt", "kid": "key-..."}`, but the `kid`, which identifies the signing key, matched nothing in the server's cache.

**Cause.** The server had downloaded the keys once, at onboarding. Anthropic rotates these keys, so a one-time copy goes stale.

**Rejected patch.** An engineer proposed fetching keys from whatever URL appeared in `iss` and checking the customer afterward. That reverses the required order. Keys should be fetched only after `iss` matches a customer issuer that you have stored.

**Fix.** The team adopted this sequence:

1. Compare `iss` with the stored customer issuers and require an exact match. Anthropic sets this claim to the customer's issuer URL, for example `https://identity.anthropic.com/issuers/iss_abcdefghijklmnopqrstuv`. The ID at the end is opaque and also appears as `tenant`.
2. Read `/.well-known/openid-configuration` under that URL.
3. Confirm that the document's `issuer` value equals the URL.
4. Download the keys from the document's `jwks_uri`.
5. Verify the signature with the key that `kid` names, and require the grant's `alg` to equal that key's `alg`, which is currently `ES256`.

**Follow-up.** The key set now refreshes on two triggers: a regular schedule, and any grant that carries an unrecognized `kid`.